**Q: Tool names in the web_fetch `only.tools` and `except.tools` lists of `anthropic_beta_agent`: case-sensitive, right?**

Right. Names are compared exactly, so upper and lower case letters are different, and two spellings that differ only in capitalization do not match. This applies to the `anthropic_beta_agent` data source in the Anthropic Terraform provider (public beta), which reads a Managed Agents agent. Under the web_fetch tool's `url_sources`, both `client_tool_results` and `server_tool_results` have an `except.tools` list for tools whose results do not contribute fetchable URLs and an `only.tools` list for tools whose results do. Every entry in those lists has a single read-only String attribute, `name`, which is the name of the tool.